The phone skill reference `crm-sample-validation.md` in the Zoom plugin for Claude gives three pieces of guidance on Zoom's CRM-Sample. It advises treating the sample as an architectural reference and not as a canonical API contract. It recommends applying migration-safe normalizers for call history fields. It also says to validate each endpoint payload against the current Zoom Phone API docs. The guidance follows the review's finding that the sample still mapped responses via the legacy `data.call_logs` shape.